An appliance maker offers a help assistant, built on the Claude API, that answers questions from product manuals. Testers find that it occasionally describes a dishwasher setting that appears nowhere in the manual. The developer has been patching this by keeping a list of known wrong answers and filtering them out by hand.

Such invented statements are called hallucinations, and three techniques minimize them in Claude's outputs:

1. **Allow uncertainty.** For this assistant, that means letting it say that it is unsure about a setting.
2. **Ground responses in direct quotes.** Answers about the dishwasher rest on exact wording from the manual.
3. **Verify claims with citations.** Each statement about a setting is checked against the passage cited for it.

These techniques reduce hallucinations, and the developer can apply them to the help assistant. Fuller guidance is at https://platform.claude.com/docs/en/test-and-evaluate/strengthen-guardrails/reduce-hallucinations.